**A user in a Claude Desktop SSH remote session types `/` and there's no `/resume` in the menu. What should I look at?**

Check three things when `/resume`, the command for continuing a session saved on the host, is missing from the slash menu:

1. The device has the Claude Desktop version that `/resume` requires.
2. The device sends requests straight to Amazon Bedrock. If it doesn't, the user can run `claude --resume` in a terminal on the host.
3. On a Claude Desktop version before 18.19841.0, the user is in a new session and hasn't sent a message yet.

The third check applies only to those earlier versions.